**No need to check the list before adding a value**

Whether `CC-4410` is already on a project tag key's list or not, a request to add it is safe to send. If it is there, the beta Admin API for Claude Enterprise leaves it alone and returns it unchanged. The response reflects the state of the list, so read `archived_at`: a timestamp there means that the value is archived. The other fields are `project_tag_key_id`, `value` and `created_at`, and the object's type is `project_tag_value`.